Resending the full history with every request is what a Messages API loop requires, because the client owns the messages array. When that array disappears from your code and the client only exchanges events, the history is being stored server-side by a session in Claude Managed Agents (beta). That storage has retention consequences. Sessions are stateful, and each transcript stays until you remove it yourself. Unless you run self-hosted Managed Agents under Legacy ZDR, the feature falls outside zero data retention (ZDR) eligibility.